The requests of a Resumable Messages turn are governed by rules about which fields can change between them. Resumable Messages is a Claude API beta (header `resumption-2026-10-08`) in which a paused turn is continued by a resuming request, so a single turn can span several requests. A developer checks these request rules before altering any field on the resuming request. One related warning concerns `messages`: the items of `incomplete_content`, the list that shows a paused response's unfinished block, are for information only and must not be sent back there.